**How do I do a follow-up turn with Claude in Rust? Do I just append every reply to the history?**

Append most replies, but not all. In the Claude API Rust SDK (the beta `anthropic` crate), chain `add_message` twice on your existing `MessageCreateParams`: first with the reply you received, then with the next user turn.

```rust
use anthropic::types::messages::MessageParam;

let message = client.messages().create(&params).await?;
let params = params
    .add_message(message)
    .add_message(MessageParam::user("And its population?"));
```

Here `client` is your `anthropic::Client`. Check the reply before you add it. Three kinds should stay out of the conversation: a reply that is empty, one that was refused, and one that was cut off in a tool call.